# Review checklist for a new grader in the Eval-Driven Agent Development workshop

In the Eval-Driven Agent Development workshop (anthropics/cwc-workshops), the eval for a slide-deck agent includes graders written in TypeScript. The workshop's CLAUDE.md sets rules for Claude that can be checked one at a time after a grader has been added.

- **The code is in the right file.** New graders belong in `src/graders.ts` by default.
- **The runner is untouched.** `src/eval-runner.ts` is the eval runner, and it should not change during the workshop.
- **No solution was pulled in.** The files under `src/graders/...` are solution graders. An import from them is acceptable only if the user asked for it.
- **Predicates carry no explicit type guard.** A type guard signature is a return annotation of the form `x is Foo`. CLAUDE.md says never to add one to predicates like the first line below. Its reasoning is that the latest TypeScript versions infer type guards, so the second line is enough and is more type safe.

```ts
.filter((x): x is Foo => x !== null)   // not allowed
.filter((x) => x !== null)             // preferred
```

- **Exports are named.** `export default` is not used.
- **The license header is present.** All `.ts` files start with these two lines:

```
// Copyright 2026 Anthropic PBC
// SPDX-License-Identifier: Apache-2.0
```

- **Nothing was committed unasked.** The Git rule appears in capitals: "DO NOT COMMIT ANYTHING UNLESS EXPLICITLY ASKED BY THE USER." A finished grader therefore stays uncommitted until the user requests a commit.